**Worked example: setting up a project channel for Claude Tag**

Priya's team is starting a billing migration and uses Claude Tag, Claude in Slack, for much of the legwork. She creates `#billing-migration` for this project alone. Keeping one channel per project holds the threads and the project's working context in a single place, and anyone who glances at the channel can see where the project stands.

To set Claude up for the channel, she sends:

```text
@Claude !configure
```

Claude replies with a link to the channel's Configure page, the same page that the **Configure** link in the footer of its replies opens.

Her first decision is where to put the rule that status updates should be short and list open questions last. She could ask Claude to remember it, which would store it in channel memory. She chooses the **Channel instructions** field because instructions there outrank channel memory. Her admin has already written workspace instructions, and her text sits alongside them.

Next she opens the **Tools and access** tab. Under **Connections** she sees which services Claude can reach from `#billing-migration`, together with any allowed domains. One service that she wants is missing. The Configure page shows these lists without letting her change them, so she asks an admin, who sets the channel's connections.

Priya has been made a channel manager for this channel, so her view of the tab includes two more cards, **Access bundles** and **GitHub repositories**, and she can edit both. Those editable cards come with being a channel manager for the channel.